**After I accept the BAA for Claude Platform on AWS, who gets the confirmation? I'd like a colleague to get a copy too.**

Anthropic sends a record of your acceptance of its Business Associate Agreement (BAA) to the email address that was entered during account setup. You can add one extra recipient, provided you do it before accepting and the address shares the domain of the setup address. When the setup address belongs to a public email provider, no second address can be added.

The email isn't guaranteed in one case. If any of your workspaces has a customer-managed encryption key, Anthropic might not send the record. In that situation, download the BAA from the **HIPAA compliance** card in the Claude Console after you accept.